**Consumer agents and merchant agents compared**

Anthropic's "A guide to the anatomy of effective commerce agents" (Ali Shazal and Matthew Koen, September 2, 2026) covers two kinds of agent. Consumer agents search, compare and assemble orders. Merchant agents answer questions about sales, run promotions and manage inventory and pricing.

**Starting model.** Both kinds are tested by a sweep, a run of the eval suite across candidate models and effort levels, but the recommended starting points differ. Merchant tasks are analysis-heavy, so that sweep starts at Opus. Latency weighs more for consumers, so that one starts at Sonnet. The numbers then decide, and the authors note that Opus 5's lift on cart-driving tasks justifies its cost difference over Sonnet in some cases and not in others.

**Waiting time.** The guide calls perceived latency, the time until the screen does something, especially critical in consumer-facing use. One remedy is a short plain-language progress line for each context-gathering step, such as "finding hotels near the water". It can be derived from a tool's existing arguments, like a search query, or written by the model through an added `user_facing_message` parameter. Total time stays about the same, but the user sees activity at a different point.

**Memory records.** A remembered fact is a small typed record made of a key, a short value, a category and the originating session. The guide's sample keys are `shoe_size`, `default_store` and `preferred_report_cadence`. Some keys are fixed in advance for every user, and the memory extractor discovers the others.

**Whose memory.** Merchant agents need an extra rule, since several operators often share one login. Memory is keyed by person rather than by account, every operator has a separate profile, and reads follow that operator's permissions. A fact stated by a district manager should not be recalled by a store manager's agent.